**Linked billing: we have per-person user profiles plus one linked profile for the company. Which ID goes on a Claude API request?**

The payer decides. In Linked billing (beta), a request billed to the customer has to carry the ID of the profile linked to the customer's Claude organization. A request that you pay for may go on carrying the individual person's profile ID.

This Python SDK request is one you pay for, because it omits `billing_policy`, and the beta header is optional in that case:

```python
client = anthropic.Anthropic()

message = client.messages.create(
    model="claude-opus-5-6",
    max_tokens=1024,
    messages=[{"role": "user", "content": "Hello, Claude"}],
    user_profile_id="uprof_01HV9Z",
)
```

Here `user_profile_id` can be the person's own profile. When the request has `bill_to: "user_profile"`, put the customer organization's profile ID there instead and send the `user-profiles-billing-2026-10-01` beta header.